**Hematologic toxicity in the clinical-trial-protocol skill's templates**

When a drug requires dose modifications, the clinical-trial-protocol skill in Anthropic's anthropics/healthcare repository tells Claude to generate 3-5 tables in protocol Section 6.2, one per major toxicity category relevant to the intervention. Templates exist for hematologic, hepatic, renal and intervention-specific toxicity. The hematologic template has six columns: toxicity, CTCAE grade (a toxicity severity grade), action, hold until, dose level on restart and discontinuation criteria. Its values are template content for a preliminary protocol, not medical advice.

Neutropenia is graded by absolute neutrophil count (ANC). At Grade 3 (0.5-<1.0 × 10^9/L) the intervention is held until ANC ≥1.5 × 10^9/L; it restarts at the same level if recovery takes ≤7 days and one level lower if it takes longer. Grade 4 (<0.5 × 10^9/L) is held to the same threshold and always reduced one level. Febrile neutropenia brings a hold, hospitalization and broad-spectrum antibiotics until the participant is afebrile for 48 hours and ANC is ≥1.5 × 10^9/L. The dose then drops one level, G-CSF prophylaxis is considered, and a second occurrence despite G-CSF ends treatment.

Thrombocytopenia uses a restart threshold of platelets ≥75 × 10^9/L. Grade 3 (25-<50 × 10^9/L) is reduced only when recovery exceeds 7 days, whereas Grade 4 (<25 × 10^9/L) restarts one level lower. Any grade with bleeding is held, transfused as needed, and restarted one level lower once platelets reach the threshold and bleeding has resolved.

Anemia differs because Grade 3 (Hgb <8 g/dL) does not trigger a hold: treatment continues at the same level with transfusion as needed. Grade 4, described as life-threatening, is held and transfused until Hgb ≥9 g/dL, then reduced one level.